**Q: What criteria did Bubble use to pick Claude?**

A: Bubble, the no-code app platform, evaluated multiple model providers for its AI agent and prioritized three things: reasoning quality, low latency and user control. Zachary Tessler, Bubble's AI Engineering Lead, called reasoning quality "a top consideration" and explained, "It helps a user decompose complex and potentially ambiguous requests into discrete actions that address their query." Latency, or response delay, mattered because the agent needed to keep pace with users building apps in real time. User control meant keeping people in charge: the agent surfaces its plan, and users approve changes before anything is applied.